# Decision Guide: Responding to Tool Calls in a Managed Agents Stream (Rust SDK, Beta)

Tool call events in a Claude Managed Agents session carry an optional `evaluated_permission` of type `BetaManagedAgentsAgentEvaluatedPermission`. The correct response depends on that value and on the event. Custom tools, announced by `AgentCustomToolUse`, are executed by your own program.

| Event | Permission | Client action |
|---|---|---|
| `AgentToolUse` or `AgentMcpToolUse` | `Ask` | Send an `Allow` or `Deny` confirmation |
| `AgentCustomToolUse` | `Allow` | Run it now and send the output |
| `AgentCustomToolUse` | `Ask` | Confirm, then wait for the echo |
| `AgentCustomToolUse` | `Deny` | Send nothing |
| `AgentCustomToolUse` | Missing or unrecognized | Do not run it |

**Paused calls.** `Ask` means the call is waiting for approval. Answer with `BetaManagedAgentsEventParams::user_tool_confirmation`, passing the call's `id` and either `BetaManagedAgentsUserToolConfirmationResult::Allow` or `Deny`. When nobody is watching the run, deny, and never allow every paused call.

**Allowed custom calls.** Pass `call.name` and `call.input`, a `serde_json::Value`, to your tool code. Return the output string through `user_custom_tool_result` with the call's ID.

**Custom calls marked `Ask`.** Your own approval is not the signal to execute. Store an allowed call under its ID, and run it once the server echoes a `UserToolConfirmation` event whose `tool_use_id` matches and whose `result` is `Allow`.

**Denied custom calls.** The server supplies the answer, so the match arm stays empty.

**Anything else.** Without a permission you recognize, leave the tool unexecuted. Returning `Err(anthropic::Error::other(...))` with a description stops your loop while the session remains open.